**Lecture notes: picking a model for structured outputs at the end of January 2026**

*Term.* Structured outputs give guaranteed schema conformance for Claude's responses.

*What happened on January 29, 2026.* The feature left beta on the Claude API for three models: Claude Sonnet 4.5, Claude Opus 4.5 and Claude Haiku 4.5. The release expanded schema support, improved grammar compilation latency and simplified integration, with no beta header required.

*What changed in code.* The `output_format` parameter moved to `output_config.format`. Teams already on the beta could go on using the beta header during the transition period.

*Where it did not apply.* Amazon Bedrock and Microsoft Foundry kept structured outputs in beta on that date.

*Case 1: converting bird-sighting notes into records with a Haiku model.* The version number matters. Claude Haiku 4.5 had supported structured outputs since December 4, 2025 and was included in the January release. Claude Haiku 3.5 was not among the three models named, and Anthropic had announced its deprecation on December 19, 2025. A new extraction job therefore belonged on Claude Haiku 4.5.

*Case 2: an agent that reviews code and reports findings in a fixed schema.* Claude Opus 4.5 was the natural pick from the list. It had launched on November 24, 2025 as Anthropic's most intelligent model, combining maximum capability with practical performance, and was aimed at professional software engineering, advanced agents and complex specialized tasks. It brought step-change improvements in coding, vision and computer use at a more accessible price point than earlier Opus models.

*Discussion prompt.* A team runs the same extractor on the Claude API and on Amazon Bedrock. Explain why the January 29, 2026 release changed the beta status of only one deployment.